Meeting a single prong, meaning one of the conditions in a purchase agreement's "Material Contract" definition, is enough to put a contract on the disclosure schedule. The agreement's definition is the test, and it is to be applied mechanically to the contracts under review. Claude receives this rule from material-contract-schedule, a skill that Anthropic includes in the corporate-legal plugin of its claude-for-legal repository.